**I set `inferenceCredentialHelperTtlSec` to 60 so Claude Desktop on 3P would fetch a fresh token every minute. Why isn't my helper running that often?**

A TTL that low has the opposite effect. `inferenceCredentialHelperTtlSec` is the number of seconds that Claude Desktop on 3P caches the output of your credential helper, the executable that prints an inference token. Normally the app checks the cached credential's expiry before each turn, but it skips that check when the TTL is 120 seconds or less. The helper then re-runs at the next session start, or mid-session when the provider rejects the credential (unless you set `inferenceCredentialHelperSilentRefreshEnabled` to `false`, which turns off mid-session re-runs). To get the per-turn check back, use a TTL above 120 seconds.